**How do I trigger the Continue with Claude path on a test server?**

*Claude's dialog box isn't on for our listing yet. How can I exercise the code that runs when someone picks Continue with Claude?*

Add the parameter by hand. In this beta flow, choosing **Continue with Claude** puts `idp_hint=claude` on the request that Claude sends your authorization server. Using your test Claude account, add the test server to Claude as a custom connector and connect it. Once the browser lands on your authorization endpoint, append this to the URL and reload:

```text
&idp_hint=claude
```

An endpoint that redirects immediately won't leave its URL visible, so copy it from the browser's network panel. If you built an optional **Continue with Claude** page of your own, click the button on it.